**Layers API version history: core API and cutouts**

The version history in the Zoom plugin's Layers API reference (anthropics/knowledge-work-plugins) dates the core Layers API of the Zoom Apps SDK to Zoom client 5.9.0. Cutouts, the shapes in which a participant's video is drawn, came later: `cutout: "person"` in client 5.9.3, `cutout: "rectangle"` in 5.11.0, and `"circle"`, `"square"` and `"verticalRectangle"` in 5.11.3. Every one of these entries is listed with SDK version 0.16.